A collection of 100,000+ compliance-reviewed expert interview transcripts is what Claude draws on through one plugin in the Claude marketplace, by that plugin's own account. Claude pulls word-for-word excerpts from the interviews, and each originating transcript is linked inline so that the data can be verified. These claims come from the marketplace listing for Guidepoint.